**Q: Where do labor hours come from in a Claude for Manufacturing quote?**

A: In the plugin's quote-build skill, labor for each operation is setup hours plus run hours at the quoted quantity, × the labor rate. The hours come from a ranked list of sources, the ladder in `hours-ladder.md`:

1. A current-revision routing, cited.
2. Else recorded closed-job actuals.
3. Else hours derived from the confirmed geometry estimate.
4. Else first principles, naming what would firm them up.

One rung is chosen per operation, never a single rule for the whole job, so two operations can sit on different rungs. The rung, the path and the cutting-data basis go on the internal sheet beside the line.